**Changing which version a Slack workspace or channel runs**

Moving a Slack workspace or channel from **Inherit** to **New**, or back, is a reversible change in Claude Tag. If the option is unavailable, check whether Claude Tag is off in that workspace or channel, since the control stays unavailable for as long as it is. To make the change, open the workspace's or channel's page, select the **Advanced** tab, and use **Claude Tag version**, which Enterprise organizations and some Team organizations have.